A directly assigned Owner role is not always enough to get a Claude Enterprise admin back in after access is lost. Under one configuration, the only member able to restore access is the Primary Owner, whom the system never removes automatically. That configuration is having identity provider (IdP) role mappings turned on. To avoid the problem, the two or more people meant to be Owners need to be members of the Owner-mapped group already at the moment the mapping is saved.